**Q: The requirements for my sub-agent say "something fast" in one place and "latest haiku" in another, and an old footnote says "haiku 4.5". Same Claude model throughout?**

The first two match, and the footnote doesn't. Claude Haiku 5.5, `claude-haiku-5-5`, is what "haiku", "haiku 5.5", "latest haiku", "newest haiku", "fast" and "cheap" all mean. The earlier `claude-haiku-4-5` is the answer only when "haiku 4.5" is named specifically. That previous-generation model is still served, so ask the author whether the footnote is deliberate.

If you port code written for Claude Haiku 4.5 to Haiku 5.5, expect breaking changes. Among them, `budget_tokens` and assistant prefill return a 400 on Haiku 5.5, as do non-default sampling parameters (on API version `2026-10-21`, any value is rejected).